**Worked example: an agent conversation on Claude Sonnet 5.5 before and after the cache read cut**

A prompt cache read is a read of prompt tokens that are held in the cache for reuse, and it is priced per million tokens. On Claude Sonnet 5.5, Anthropic lowered that price from $0.20 to $0.10. The token and turn counts below are hypothetical and serve only to show the arithmetic.

**Setup.** Suppose an agent running on Claude Sonnet 5.5 works through a task in 100 turns and reads an average of 50,000 tokens from the cache on each one.

1. Total cache reads come to 100 × 50,000, or 5 million tokens.
2. At the former rate, those reads cost 5 × $0.20 = $1.00.
3. At the current rate, they cost 5 × $0.10 = $0.50.

Whatever the volume, the cache read charge is half of what it was. A job with 200 million cached tokens read would drop from $40 to $20.

**From one line item to the whole bill.** Halving the cache read charge does not halve total spending, because the cut covers cache reads only. Anthropic puts the overall effect at about 20% cheaper for Claude Sonnet 5.5 on most agentic work. Its explanation matches the setup above: a long agent conversation reads from the cache on every turn, so each turn benefits from the reduced price.

**Limits of the calculation.** Both rates used here apply to Claude Sonnet 5.5 alone. Since the price of a cache read varies by model, repeating the exercise for a different Claude model requires that model's own rate.